A developer at a courier company has a Model Context Protocol (MCP) tool that asks for a pickup address and a delivery address. Sometimes only the pickup address comes back. Her workaround is to fail the call and hope the user starts over.

Multi Round-Trip Requests (MCP proposal SEP-2322, Final, created 2026-02-03) recommends asking again. A server states what it needs in `inputRequests`, and the client may fail to send all of it in `inputResponses`. If the missing information is necessary for processing the request, the server SHOULD respond with a new `InputRequiredResult`, the result whose `resultType` is `"input_required"`.

Her server therefore returns such a result with an `inputRequests` entry for the delivery address. The recommendation applies when the server needs the omitted data to go on. The finalized proposal is preserved as history, and the current MCP specification sets the authoritative requirements.